**The `fallback` block: what to keep on the next turn**

A `fallback` block marks a handover between models in a Claude API response that used server-side fallback (beta). When the assistant turn goes back on the next request, each `fallback` block stays where it appeared. Every `text` block stays too, as does any block that follows the last `fallback` block. The editing rules for other block types matter only after a refusal partway through a stream, because that is when blocks come before the last `fallback` block.